**`is_error` on a Claude Agent SDK result message**

`is_error` set to `true` on a Claude Agent SDK result message marks the run as a failure. It happens, for example, when the final model request ended in an API error or in a refusal. If such a result also carries a `structured_output` value (the field that normally holds JSON validated against your schema), do not use it. The rule holds even when the result's `subtype` is `success`, so check `is_error` separately in both TypeScript and Python.